Long-lived outbound TCP 443 sessions to `elm.relay.anthropic.com` and `maple.relay.anthropic.com` are expected traffic on a network that runs MCP tunnels for Claude Enterprise. They are opened during runtime. The component of the tunnel stack responsible for them is the tunnel client, named `tunnel-client`, and firewall rules need to let it reach those two destinations.